A build-automation agent on Claude Opus 5.6 receives a standing hint after each tool round. This round the shell also crashed, and the app needs to report that once. The developer wonders whether both must be merged into a single string.

They can stay separate. In the Messages API, several turn-scoped system messages may follow the last user message back to back, and all of them render in the order given. A turn-scoped message is a `role: "system"` message with `clear_at: "next_user_message"`, which the model receives until a later user message exists.

```json
[
  {
    "role": "system",
    "clear_at": "next_user_message",
    "content": "Request independent reads in one turn."
  },
  {
    "role": "system",
    "clear_at": "next_user_message",
    "content": "The shell exited with status 137."
  }
]
```

Both entries go after the `user` message holding the tool results. This beta feature requires the `mid-conversation-system-clear-at-2026-08-21` header.